**Claude Tag workspace list stops at 20 results. How to get the rest?**

Twenty is the default page size of the Claude API's beta List Slack Workspaces endpoint. Set `limit` to any number from 1 to 100 to change it. For further pages, read `next_page` from the response and send that value as the `page` query parameter. It is an opaque cursor, not a page number, so pass it back unchanged. When `next_page` is null, you have the last page.

A cursor resumes only a request with the same `include_inherited` value, so keep that parameter constant while paging.

```bash
curl "https://api.anthropic.com/v1/organizations/claude_tag/slack_workspaces?limit=100&page=$NEXT_PAGE" \
    -H 'anthropic-version: 2026-10-21' \
    -H 'anthropic-beta: experimental-claude-tag-2026-10-21' \
    -H "Authorization: Bearer $ANTHROPIC_API_KEY"
```